Claude Duet is a proactive agent. Working with Claude usually begins when a person has time to ask a question or start a task, but new work keeps arriving while that person is busy. Claude Duet helps at two points. Before the person starts a task, it can notice new work or updates and take the first step. After the person steps away, it can coordinate work already under way, whether they began it alone or with Claude, and keep it moving when the app is closed.